**I want my Cowork ad recap to tell us what to do, not just list numbers, and nobody here reads long Slack posts. How should I word the request?**

Two phrases in the Claude Cowork prompt handle this. Asking for "what worked, what didn't, and what we change" makes the analysis finish on a recommendation rather than a table. A length limit such as "top three movers" keeps the Slack post short enough that the team actually reads it. Both ideas appear in this prompt:

```
Analyze this campaign's ad performance and build the recap deck: what worked, what didn't, and what we change next time. Post a digest to the team Slack with the top three movers, and create a shared artifact I can refresh from the underlying data.
```